A sysadmin is resuming a security scan of a checkout that belongs to a colleague's account on a shared build server. Git fails there, and he wonders whether Claude will mark the folder as safe to get past the error.

The continue-scan recipe of the Claude Security plugin for Claude Code forbids that. It tells Claude never to add a git `safe.directory` entry, "not even for one call". Such an entry makes git apply that owner's `.git/config`, and that file can run commands. Claude may name the option only together with the words "if you trust that owner".

What the recipe prescribes for a git failure is a report and a stop: Claude tells him what git printed and that `/claude-security continue the scan` works again once git can read the repository.